Default Workspace access on Claude Platform is broad. Any service account can use it, and so can any user whose organization role permits API access, on top of whichever workspaces they have been added to. This matters for custom Skills (Agent Skills that you upload), because they are accessible across their whole workspace. A Skill that has to stay separate belongs in a workspace of its own, reached only with API keys scoped to that workspace.